A volunteer who chairs a neighborhood association wants a tally in the monthly Zoom meeting that goes up when people tap a button, plus an on/off switch showing whether questions are open. His nephew will code it, but neither of them wants to run a machine just to keep the numbers matched.

SDK messaging suits this job. The Zoom plugin's Collaborative Apps guide, in Anthropic's knowledge-work-plugins repository, presents it as the simplest of its three synchronization patterns for a Zoom App and rates its complexity as low. It uses two SDK calls, connect() plus postMessage(), and needs no server for state sync. The guide says it is best for simple state such as counters and toggles, which describes both the tally and the switch. For polls, games and dashboards, the guide recommends a server relay instead.